Perhaps a call made with Anthropic's Rust SDK for the Claude API misbehaves, or you have an idea for improving the beta `anthropic` crate, or something about it is unclear. All three cases lead to the same step, which is opening an issue on GitHub. The repository is `anthropics/anthropic-sdk-rust`, and its issues are at https://github.com/anthropics/anthropic-sdk-rust/issues.